Conference season is over, and the contractor who built an attendee Q&A assistant is cleaning up. She assumes that everything she tears down goes into an archive.

With the Anthropic Terraform provider, most supporting pieces of Claude Managed Agents are deleted, not archived. This is what `terraform destroy` does to each:

| Resource | Result |
| --- | --- |
| `anthropic_beta_environment` | Environment deleted |
| `anthropic_beta_vault` | Vault deleted |
| `anthropic_beta_vault_credential` | Credential deleted |
| `anthropic_beta_memory` | Memory document deleted |
| `anthropic_skill` | Skill deleted, with every version |
| `anthropic_beta_memory_store` | Store deleted, unless it's archived |

The skill deserves a second look before she runs the command, because its earlier versions go with it. The `beta_` types call beta APIs. Deletion protection, which some resources have and which is on by default, makes `terraform destroy` stop with an error while it's on.